# Worked example: A seller's day with Claude

Consider a seller with a customer call in the afternoon. The example is imagined, and it uses the Salesforce in Claude plugin along with three tools that work directly in Claude.

1. **Research.** The seller begins by asking Claude about the customer's company. Company research is one of the four jobs that Anthropic lists for the Salesforce in Claude plugin.
2. **Call prep.** With the same plugin, the seller prepares for the call.
3. **Brainstorming.** To sketch possible talking points, the seller opens Claude Whiteboards, which lets users brainstorm in Claude.
4. **After the call.** The plugin drafts a CRM (customer relationship management) update, and the seller uses it to review pipeline.
5. **Sharing numbers.** The seller builds a sheet and shares data without leaving Claude. Anthropic introduced Claude Sheets and Claude Data for this kind of work, together with Whiteboards.

In this example a person leads and Claude assists at each step. Anthropic's own sales team shows another arrangement for inbound, meaning customers who contact the company first. That team rebuilt inbound using Claude Managed Agents. Carl Johnson, a sales development leader at Anthropic, reports that most inbound customers now get their answers from a Claude-powered buying agent, and that this changed the way the sales team works.